# No success message is needed after a click

A developer automating a gym's class-booking website with Claude has written the code that presses buttons. She is now drafting strings such as "button pressed OK" to send back so that Claude knows the action happened.

She can drop them. In the beta browser toolset of the Anthropic Python and TypeScript SDKs, a driver's `left_click` method has no return value, and Claude reads "Clicked." afterward. The driver is her subclass of `BetaAbstractBrowserToolset20260801`, which operates the browser. The method receives a `BetaBrowserLeftClickInput` with `target` and `tab_id`, and it passes both to her own automation wrapper, called `backend` here.

```python
def left_click(
    self, context: BetaToolsetCallContext, input: BetaBrowserLeftClickInput
) -> None:
    self.backend.click(input.target, input.tab_id)
```

The Python return annotation is `None`. The TypeScript method is async, so its return type is `Promise<void>`, and its body is `await this.backend.click(input.target, input.tab_id);`.